A junior lawyer is about to check whether a client's new café name is available, and she wants references she can trust. The cold-start-interview skill in Anthropic's ip-legal plugin, part of the claude-for-legal repository, advises connecting a research tool before the first clearance, the plugin's check on a proposed trademark. The skill gives the reason in Claude's voice: "Without one, I'll flag every citation as unverified — with one, I verify them against a current database."

How she connects it depends on where she works. In Cowork, she goes to Settings → Connectors. In Claude Code, she authorizes the tool when a skill prompts her. If she skips this step, every citation in her clearance output comes back flagged as unverified.